**Showing estimated cost in Claude Desktop**

An administrator who wants Claude Desktop to display estimated cost has had managed settings for it since 2026-08-25, when v1.37937.0 shipped. The switch that shows the estimate takes a `boolean` and is called `inferenceModelPricingEnabled`. Prices for models are supplied as an array of objects (`object[]`) under the key `inferenceModelPricing`. A multiplier on the price, given as a `number`, goes in `inferenceModelPricingMultiplier`. That release was the first to include any of the three keys.